**Uploads, device folders, and other connectors under label blocking**

When a user uploads a labeled Word file directly in Claude Desktop, the Microsoft Purview label list that an administrator configured doesn't stop Claude from receiving it. The same is true of a file in a folder on the device, or content that a different connector supplies. All three paths bypass the local Microsoft 365 connector, where that list is stored as `sensitivityLabels`.